Anyone checking which Claude Platform features are eligible for HIPAA readiness can count file viewing and editing among them. The applicable endpoint is `/v1/messages`, called with the Anthropic-defined tool that handles the `view`, `str_replace`, `create` and `insert` commands on text files. That tool is the text editor tool, supplied to Claude under the name `str_replace_based_edit_tool`.